## `allowedAdminConsoleOrgUUIDs` and API key sessions

`allowedAdminConsoleOrgUUIDs` is one of the keys in a computer's managed settings that can name an organization. When it names the organization, a Claude Code session that uses `ANTHROPIC_API_KEY`, `ANTHROPIC_AUTH_TOKEN`, or `apiKeyHelper` sends its OpenTelemetry data to the collector set in that organization's Enterprise Admin Console. The outcome differs on a computer that uses `forceLoginOrgUUID`, where that session doesn't start.